**Q: If the tabular-review skill in Anthropic's corporate-legal plugin writes CSV, I take it the single-quote prefix isn't the whole job?**

Correct, CSV needs one more step. The skill's Excel Output Spec in anthropics/claude-for-legal has Claude defend against formula injection by prefixing a single quote to text sourced from documents, tool results or user pastes, in Excel, Sheets and CSV alike. For CSV it also requires escaping embedded commas, double quotes and newlines using RFC 4180 quoting. CSV comes up as the fallback format when the Office agent is unavailable and openpyxl is not installed.